To list Safety Cases on Claude Models on Google Cloud (Anthropic managed), build the address from the form of the base URL that leaves out the workspace, then add a path such as `/v1/compliance/review/cases`. Google Cloud credentials authenticate the call. The beta Safety Cases API also requires the caller to hold the IAM permissions for Safety Cases, which apply to all workspaces and should be given to few callers. One role that contains them is `roles/claude.admin`.